**I may have mistyped my rule ID. Which status would Anthropic's federated token exchange return for that?**

That depends on the typo. In Workload Identity Federation, a malformed `federation_rule_id` returns `400 invalid_request_error`, as does a request that lacks a required field. An ID that simply doesn't exist returns `401 authentication_error`, and the same error covers a rule that is archived or that your JWT isn't authorized for. Anthropic merges those cases to prevent enumeration of rules. The Claude Console's authentication history offers a clue: a `401` with no matching entry usually means Anthropic didn't recognize the `federation_rule_id`. Confirm the `fdrl_` ID in the Claude Console, and check that the rule hasn't been archived.